`group_member_removed` records in the Claude Compliance API feed (`GET /v1/compliance/activities`) that one or more members were removed from the group in its required `group_id` field. The optional `member_ids` array holds tagged IDs: user IDs, or service account IDs (`svac_...`) when a service account was removed. One exception affects how the array should be read. A member that the request named but that was not in the group is listed there too, as a user ID.